A valid key, correctly sent in `x-api-key`, can still receive a 404 `not_found_error` with only the words `Not found` from Anthropic's Compliance API. One possible reason is that no log exists which that particular key is able to read. This reading applies to the transparency log endpoints, so a handler for those calls should not assume that the bare message always indicates a missing key or a wrong path.